**Q: Migrating an older pipeline to structured outputs. It streams, counts tokens up front, runs nightly batches and prefills the assistant turn. What has to go?**

Only the prefill. Message prefilling, where you write the start of Claude's reply yourself, is incompatible with Claude API structured outputs. Remove it and let the JSON schema in `output_config.format` define the shape of the response.

Streaming, token counting and the Batches API all work with structured outputs, as does extended thinking if you add it later. Citations are the other incompatible feature and return a 400 error. One caution applies to the nightly batches on Claude Opus 5.6 or Claude Sonnet 5.6: a request whose output never matches the schema is reported as `succeeded`, so check each result for `stop_reason: "schema_enforcement_failed"`.